When an application retrieves a Managed Agents session from Amazon Bedrock with `GET /anthropic/v1/sessions/{session_id}`, the response body describes that one session and carries `"type": "session"` at its top level. The Claude API gives this response shape the name `BetaManagedAgentsBedrockSession`, and it is the declared return object of the beta endpoint called Get Session (Amazon Bedrock).